**Passing an agents configuration as a file in Claude Code**

Giving Claude Code an agents configuration by file path works only in a command that includes `--print`, or `-p`. Without it, the value has to be a JSON object, and a path is rejected with `Error: --agents takes a JSON object, or a file path only with --print (-p)`. A missing file is reported as `Error: --agents file not found`, and a bad configuration as `Error: Invalid --agents configuration:`. The flag governed by these rules is `--agents`.